Sealed Safety Data, which Enterprise Frontier Safeguards (EFS, beta) can keep in your own bucket, might still go to Anthropic-managed storage just after a workspace gets that bucket. Anthropic's servers don't all pick up the change at once. Confirm that new objects arrive, wait another 10 minutes, and limit the workspace to test requests without sensitive data in the meantime. Claude Platform has one exception: for an existing Legacy Zero Data Retention (ZDR) workspace receiving its first bucket, Anthropic retains no more data than on Legacy ZDR until the change takes effect.